**Should a blank `thinking` block before a tool call be treated as an error or get a placeholder?**

*My timeline UI prints "(no details)" for these, and I'm thinking of adding a retry.*

It isn't an error, and the placeholder should go. On models that write progress updates as `thinking` blocks, such as Claude Sonnet 5.6, an update block may be empty no matter which `display` value you send. That covers `"updates"`, `"summarized"` and `"titles"` as well as the default `"omitted"`.

Progress updates, the beta Claude API feature for short notes between tool calls, have a plain rule for this case: when the block has no text, show the user nothing for it.